Andy Waters, CTO of the sermon-to-content company Pulpit AI, was the person who suggested trying Claude. In Anthropic's case study, where the model named is Claude Sonnet, he gave the reasoning: "We chose Claude for its superior ability to parse theological ideas without sounding robotic or obviously written by AI." He also reported that customers noticed the improvement, saying that Claude sounds human and can adopt the "voice" of the preacher.